**Adding routing headers to exported telemetry**

A collector may need routing headers, such as `X-Scope-OrgID` or `X-Tenant`, on the telemetry that Claude Desktop on third-party (3P) exports. List them as name and value pairs in a JSON object:

```json
{"X-Scope-OrgID":"tenant-a","X-Tenant":"agency"}
```

Write that object as a JSON string and assign it to the `otlpHeaders` key. The value stays unencrypted on the device, since the app regards it as routing configuration rather than a credential.